"Who pays if our own API key slips out on a farm's request?" asks the owner of a crop-advisory service. Each farm is linked through Linked billing (Claude Platform OAuth, in beta) and has an OAuth access token that can bill only that farm, but a stray `ANTHROPIC_API_KEY` can replace the token in some clients, such as the `ant` CLI.

What the request carries determines the answer. If it has only the `anthropic-user-profile-id` header and lacks `bill_to: "user_profile"`, Anthropic bills the service's operator. If it has neither, the operator pays too. Naming the farm in the header is not enough.

The outcome changes when the header is joined by `billing_policy` with `bill_to: "user_profile"` and the `user-profiles-billing-2026-10-01` beta header. A request sent with the key then fails or bills the farm that the header names.